`role: "system"` became a valid role inside the Messages API `messages` array for Claude Opus 4.8 on May 28, 2026. An entry with that role, sent after a user turn, is called a mid-conversation system message. Requests needed no beta header to use one. The position was not unrestricted, however: these messages were subject to placement rules, so a developer had to check those rules before inserting a system entry into a conversation.